A partner relations manager at a shipping firm hears three complaints about a proposed upgrade. Support staff want fewer bad records, customers want to see parcels move without waiting, and some carriers refuse to stop sending spreadsheet-style files. He wonders whether one project can address all three.

The integration modernization sample scenario in Anthropic's Code Modernization Playbook lists three matching benefits. In it, a logistics company moves from FTP file exchange to a REST API using Claude Code. First, integration errors fall through structured validation; the scenario puts the reduction at 90%. Second, real-time tracking via WebSocket connections replaces FTP delays. Third, backward compatibility is maintained with a CSV batch upload endpoint, so the legacy file format is still accepted. These outcomes belong to the playbook's sample scenario about an unnamed company, and the manager should cite them that way when he answers the carriers.